**Design note: the three things built in AI Fluency for Scientists (beta)**

Learners in the Claude Academy course AI Fluency for Scientists (beta) build a workspace, an agent and a benchmark. Each answers a limitation that the course names.

**The workspace.**
*Limitation:* without context about your work, AIs tend to give generic answers.
*What gets built:* a workspace where Claude already knows your research, so you stop explaining it.
*Related teaching:* "Give AI the context and goals it needs" explains what an AI must know and how to make that knowledge last between sessions. It ends with an AI familiar with your research, your methods and your goals, plus five experiments to run with it.

**The agent.**
*Limitation:* in a chat you direct every step, so the AI saves time only while you are present.
*What gets built:* an agent that finds the new papers in your field and reports to you every week.
*Related teaching:* "Learn to work agentically" covers handing over a whole workflow and knowing whether the result can be trusted. Besides the weekly agent, it yields a tested skill that does part of your work the way you would do it.

**The benchmark.**
*Limitation:* new models come out often, and their public scores reveal little about your own work.
*What gets built:* a five-task benchmark that shows whether a new model is better at your work.
*Related teaching:* "Set benchmarks for the progress that matters to you" gives a repeatable way to measure whether AI is improving at the tasks you care about. When a model is released, your benchmark answers that question in minutes. This part also has you decide ahead of time what you will do once a model is better.